**Design note: an MCP authorization server that accepts Client ID Metadata Documents**

*Basis.* This note follows SEP-991, a Model Context Protocol (MCP) proposal created 2025-07-07. The SEP is Final and historical, so requirements should be confirmed against the current MCP specification. A Client ID Metadata Document is a JSON description of an OAuth client, hosted at the HTTPS URL that the client uses as its `client_id`.

*Problem.* Dynamic Client Registration (DCR), where clients send metadata to a register endpoint, obliges a server to manage an unbounded database, deal with expiration, and believe self-asserted metadata. SEP-991 lists all three as drawbacks.

*Trust model.* With metadata documents, the server can trust a client that it has never met. It has three kinds of evidence: the HTTPS domain where the metadata is hosted, the content of the metadata, and domain reputation and security policies.

*Policy choice.* The operator keeps full control over access. An open server can accept any HTTPS `client_id`, which gives maximum interoperability. A protected server can limit access to trusted domains or to specific clients, which serves the common case of a server developer who wants only a set of trusted clients.

*Checks after each fetch.*

1. The `client_id` matches the URL.
2. The requested `redirect_uri` appears in the allowed list.
3. The document has a valid structure.
4. The trust policy allows the domain.

The fourth check is where the trust policy takes effect. A failed validation produces an error response with `error=invalid_client` or `invalid_request`.

*Caching.* The server caches fetched metadata for later requests and respects HTTP cache headers when doing so.